Lena tagged her morning refactoring session for the billing team's usage report, then sent the session to the background while she attended a review. She wonders whether the rest of the work still counts toward that team. The answer depends on her Claude Code version.

A claude.ai Project chosen with the `/project` command (Claude Code v2.1.345 or later, on eligible Enterprise plans) applies until Claude Code restarts, unless a source with higher precedence names a Project, such as the `CLAUDE_CODE_ATTRIBUTION_PROJECT` environment variable. Background sessions are treated differently by version. On v2.1.347 or later, a background session keeps that Project, even across restarts. Before v2.1.347, the Project stopped applying as soon as the session was moved to the background.

If Lena runs an earlier version, her background work was no longer using the Project she picked. Updating to v2.1.347 or later fixes that for future sessions.